**Q: Sketching the architecture for a document service. If a worker sends a batch of PDFs to Claude, does the call block until the answers are ready, or do I need a second step?**

Plan for a second step. The Message Batches API handles PDF batches asynchronously: creating the batch submits your requests, and the processing happens afterward. Your service therefore has three jobs. It submits the batch, which in the Python SDK means calling `client.messages.batches.create(requests=[...])`. It then checks how processing is progressing. Finally, once processing has ended, it retrieves the results. Design the worker so that submission and result collection are separate stages, and don't expect Claude's answers about the PDFs to come back from the create call itself.